Claude Platform on AWS creates a Message Batch, a group of Messages API requests processed together, at a regional URL. The request carries the `anthropic-version: 2026-10-21` header and an `anthropic-workspace-id` header naming the workspace, alongside AWS SigV4 signing:

```bash
curl https://aws-external-anthropic.$AWS_REGION.api.aws/v1/messages/batches \
    -H 'Content-Type: application/json' \
    -H 'anthropic-version: 2026-10-21' \
    --aws-sigv4 "aws:amz:$AWS_REGION:aws-external-anthropic" \
    --user "$AWS_ACCESS_KEY_ID:$AWS_SECRET_ACCESS_KEY" \
    -H "x-amz-security-token: $AWS_SESSION_TOKEN" \
    -H "anthropic-workspace-id: $ANTHROPIC_AWS_WORKSPACE_ID" \
    -d '{"requests": [{"custom_id": "my-custom-id-1", "params": {"max_tokens": 1024, "messages": [{"content": "Hello, world", "role": "user"}], "model": "claude-opus-5-5"}}]}'
```